**How to Set Up Your Sidebar in Claude's New Look**

These steps apply to the new look, a beta layout for Claude on the web and Claude Desktop that is rolling out gradually on Free, Pro, Max, and Ultra plans. Team and Enterprise plans don't have it.

1. **Start something.** Click "New chat" in the sidebar for an ordinary chat. For a project, doc, deck, or design, hover over "New chat" and click the arrow, or "Create" if you see that instead. Templates are in the same place, and also under New in Library, the sidebar area that holds your chats and artifacts.

2. **Pin the chats you return to.** Hover over a chat, click its three-dot menu "···," and select "Pin." It appears under Pinned, at the top of the sidebar.

3. **Pin a connector app.** Hover over Library, click "+," and select "Pin to sidebar." Some Free accounts don't have this "+," and health and banking apps can't be pinned yet.

4. **Group related work.** Sections are headings of your own that can hold chats, artifacts, projects, and apps. Drag an item into a section, or open the item's "···" menu and select "Move to section."

5. **Widen or narrow Recents.** Recents lists chats from the last day, or your most recent chats. Hover over Recents and click the filter icon to show the last week or "All chats." Clicking "Show all" opens the rest in Library.